**Our repo now has a huge number of skills, and Claude Code keeps ignoring one that obviously fits the task. It used to work. What changed?**

The description may have been dropped. Claude Code always loads skill names, but once there are many skills, some of them lose their descriptions completely. The keywords Claude relies on to judge whether a skill applies can disappear along with the description.

Write brief descriptions, and put first the words that a real request would use, such as "writing or modifying tests in `packages/api/`". The name and description sit in the frontmatter of `SKILL.md`:

```markdown
---
name: api-testing
description: Testing patterns for the API package. Use when writing or modifying tests in packages/api/.
---
```